The finance lead at an e-learning company asks what an upgrade would cost. The company's coding agent, which maintains its course player, reads about 30 million tokens and writes about 5 million each month, and the engineers are curious about the most capable model.

Claude Platform prices input and output separately, per million tokens. Claude Opus 5.6, the model for long-running agentic coding and knowledge work, costs $4 for input and $20 for output. Claude Fable 5.2 costs $8 and $40, double on both sides.

| Model | Input (30M) | Output (5M) | Total |
| --- | --- | --- | --- |
| Claude Opus 5.6 | $120 | $100 | $220 |
| Claude Fable 5.2 | $240 | $200 | $440 |

At identical token counts, moving to Fable 5.2 doubles the bill. Organizations on zero data retention should check the data retention requirements before using either model.